**Q: There's a `threading.Lock` in the journal of the Claude orchestration mode example. Doesn't that force my "parallel" subagents to run single file?**

No, because the slow part happens outside it. In the Python example's `journaled` helper, which caches subagent results in a JSON file, both the cache lookup and the `compute()` call that runs the subagent execute without the lock. It is held only for the short persist step:

```python
with _journal_lock:  # fan-out writes from many threads
    journal = _load_journal()
    journal[key] = result
    temp = f"{JOURNAL_PATH}.tmp"
    with open(temp, "w") as file:
        json.dump(journal, file)
    os.replace(temp, JOURNAL_PATH)  # atomic on POSIX and Windows
```

Inside the lock, a thread reloads the journal, adds its key, writes the `.tmp` file, and swaps it in with `os.replace`, which is atomic on POSIX and Windows.